A backend developer testing her team's integration with Claude.ai notices what looks like a security hole, and her first instinct is to open a ticket on GitHub where she usually files bugs. The security policy (SECURITY.md) of the anthropics/claude-ai-mcp repository asks her to take a different route. Anyone who discovers a security vulnerability related to Claude.ai or to MCP (Model Context Protocol) integration is asked to report it through Anthropic's responsible disclosure program, found at https://www.anthropic.com/responsible-disclosure. The policy is explicit about the channel to avoid: "Please do not report security vulnerabilities through public GitHub issues." The repository's Issues page remains the place for ordinary bugs and feature requests, so she keeps her finding out of it and submits the report at the disclosure address.